**The directory portal says "Already submitted by another organization" when I hit Submit for review, but it's my own repo! I did send it through the Claude Console a while back. Is that related?**

It can be. Until an earlier Claude Console plugin submission is withdrawn or moved, the developer portal for Anthropic's directory (claude.ai/directory/manage) can refuse **Submit for review** for the same repository and folder with **Already submitted by another organization**.

Open **Plugin submissions** in the Claude Console. If your submission has a **Withdraw** button, select it and submit again in the portal from a claude.ai account. If it has none, delete your portal draft for that repository and folder, then email `directory@anthropic.com` to have the submission moved.